Three differently dated search tool names turn up in a wedding venue scout's codebase: `web_search_20250305`, `web_search_20260209` and `web_search_20260318`. The developer tidying it up wants to know which of them trim results before Claude reads them.

That trimming is called dynamic filtering: on Claude 4.6 and later models, including Fable and Mythos, Claude writes and runs code to filter search results before they enter the context window. In the Claude API the feature begins with `web_search_20260209` and `web_fetch_20260209` and is built into later versions. So `web_search_20260209` and `web_search_20260318` both have it. The earlier `web_search_20250305` is still available, but it searches without dynamic filtering.

To get filtering on every venue search, the developer replaces the oldest entry with a version dated `_20260209` or later, such as `{ "type": "web_search_20260318", "name": "web_search" }`.